**Worked example: following a resumed subagent through `run_id`**

In the TypeScript Agent SDK, `SDKTaskStartedMessage` (`type: "system"`, `subtype: "task_started"`) announces that a task has begun. It always has `task_id`, `description`, `uuid` and `session_id`, and its optional `task_type` distinguishes kinds such as `"local_agent"` (subagents), `"local_bash"` (Bash commands and Monitor watches), `"mcp_task"` (background MCP tool calls) and `"remote_agent"`.

A task can run more than once under one `task_id`. These trimmed messages come from a background subagent that was resumed once:

```json
{"subtype": "task_started", "task_id": "a5c2e8f41b09d7a36", "run_id": "0mubbs7i8-6f0c2d41"}
{"subtype": "task_notification", "task_id": "a5c2e8f41b09d7a36", "run_id": "0mubbs7i8-6f0c2d41", "status": "completed"}
{"subtype": "task_started", "task_id": "a5c2e8f41b09d7a36", "run_id": "0mubc18m1-b7719e05"}
```

All three lines share a `task_id`, but the third has a new `run_id`, the identifier of a single run (Agent SDK v0.3.292 or later). The notification carries the first run's ID, so the `"completed"` status describes the first run. The same matching works for `task_progress` and `task_updated` messages, for the run's entry in each `SDKBackgroundTasksChangedMessage`, and for the `runId` on the origin of the user message delivering the run's notification.

Suppose the interface now shows `0mubc18m1-b7719e05` and a message with `0mubbs7i8-6f0c2d41` arrives. One task's run IDs sort as plain strings in the order the runs started, so a comparison exposes it as late:

```typescript
function isLate(messageRunId: string | undefined, shownRunId: string): boolean {
  return messageRunId !== undefined && messageRunId < shownRunId;
}
```

Apart from this comparison the value is opaque. When `run_id` is missing, fall back to `task_id`. One such case is the `task_notification` with which a resumed session closes a task that the earlier process started.